A database backup of self-hosted Claude Managed Agents is encrypted, so a test load has two stages joined by a pipe: decryption, then restore. The second stage is `pg_restore`, given the flags `--no-owner --exit-on-error` whether you deploy on Docker Compose or on Kubernetes. The first stage takes two paths that you fill in, one for the backup key (shown as `cma-backup.agekey`) and one for the backup file (shown as `cma_server-<old-version>.dump.age`). The tool that handles it is `age`, version 1.4.0 or later:

```bash
age -d -i cma-backup.agekey cma_server-<old-version>.dump.age
```